**The part of the bucket that Anthropic can't alter**

Your team's responses are the one kind of review file in an Enterprise Frontier Safeguards (EFS, beta) bucket that Anthropic's roles can't create, modify, or remove. Anthropic is unable to read a response under a KMS key other than the bucket's, so leave the default encryption in place when writing. To let a user add responses, extend their existing read permissions with `kms:GenerateDataKey` on the key and `s3:PutObject` on `review-responses/*`. That path is the `review-responses/` prefix of your customer-owned Amazon S3 bucket.